Building a campaign content calendar begins with fixed points such as the launch, events, product releases and seasonal moments. From those dates the planner counts back through production lead times, then checks that awareness, consideration and conversion are each covered by content. Related pieces get grouped under weekly or bi-weekly themes, and the mix is spread so the audience meets the campaign across touchpoints rather than mostly on one channel. Flexibility is added last. That six-step sequence is the Calendar Planning Process of campaign-plan, the campaign brief skill in Anthropic's marketing plugin.